**Planning ahead: we'll call Claude Opus 5.6 through Claude Models on Google Cloud (Google managed). Is there a setup step before the first request?**

There is one tied to the model's 30-day data retention requirement: turn on data sharing. Until that's done, requests to Claude Opus 5.6 on Claude Models on Google Cloud (Google managed) return a 403 error. The exception is a project approved to use the model with zero data retention (ZDR), which is exempt from the step. Note the status code if you write error handling for more than one platform. This platform answers with a 403, whereas the Claude API returns a 400 when a request doesn't meet the retention requirement.